**The setup passed, but reviewers can't open anything**

A real-estate listings startup connected its Google Cloud Storage bucket to Claude Platform, and the connection test passed. The staff who are supposed to review cases still can't open the files, and the developer had assumed that the setup file covered them.

It doesn't. In Enterprise Frontier Safeguards (EFS), a beta offering whose customer-owned storage keeps a workspace's Sealed Safety Data in your own bucket, the setup file from the Claude Console gives your team no access for reviewing or responding to Safety Cases, the cases that your organization reviews itself under EFS. You grant that access in Google Cloud IAM.

Keep the grants narrow. Inside the folder named after your Anthropic organization ID, limit read access to `transcripts/`, `review-cases/`, `review-summaries/`, `review-notices/`, and `review-responses/`. Limit create access to `review-responses/`, the folder where your team writes its responses.